A computer science student is packaging her first local MCP server for a class demo and asks how little she can write and still have a valid package description.

She is writing a manifest for MCPB, which bundles a local server with its runtime. Under schema v0.4, six top-level fields are required: `manifest_version` (set to `"0.4"`), `name` (a unique package identifier in lowercase with hyphens), `version` (her package's own semver version), `description` (a one-line summary shown in the marketplace), `author` (`{name, email?, url?}`, so only the name is mandatory) and `server` (entry point and launch configuration).

```json
{
  "manifest_version": "0.4",
  "name": "hello",
  "version": "0.1.0",
  "description": "Minimal MCPB server.",
  "author": { "name": "Your Name" },
  "server": {
    "type": "node",
    "entry_point": "server/index.js",
    "mcp_config": {
      "command": "node",
      "args": ["${__dirname}/server/index.js"]
    }
  }
}
```